**Before using an outcome in Claude Managed Agents, do I have to set up a second agent to act as the judge?**

No setup of that kind is needed. As soon as you define an outcome (the target result plus a way to measure it) in Claude Managed Agents, which is in beta under the header `managed-agents-2026-04-01`, the harness provisions a grader automatically. The grader evaluates the artifact, such as a spreadsheet the agent built, against your rubric of scoring criteria. It runs in a context window separate from the main agent's, and that separation is deliberate: it keeps the implementation choices the agent made along the way from influencing the evaluation.